A consultant auditing an agent's output sees several earlier claims under one customer's name and needs to know which of them count against that customer. The records belong to desk_agent, an eval in the anthropics/claude-cookbooks repository whose claims and policyholders are all invented.

Step 9.9 of its fictional Acme Insurance manual defines the prior claim frequency indicator in the fraud score. It counts only this policyholder's ledger rows that meet two tests: the status is "paid", and the loss date falls in the 36 months ending on the current date of loss. That window starts on the same calendar day 36 months earlier and ends the day before the loss. Claims closed without payment are not counted, and neither is the current claim. The consultant filters the ledger by policyholder, status and date, then counts what remains.